An engineer at a ski-rental company has to explain to her manager what work remains before their Claude-based gear recommender can be classed as non-promptable, which on Claude Platform requires limits that the product enforces. She wants a few headings for the plan.

The guardrails fall into three groups:

1. **Guardrails that limit output.** Claude returns the company's own data through structured outputs, or answers only from content the company controls, checked with citations. The two features can't be combined in one request.
2. **Guardrails that limit instructions.** The company writes every instruction itself and protects against hidden instructions in files, transcripts, and web pages.
3. **Guardrails that keep limits working.** The team screens requests and replies, checks for workarounds, tests and monitors the limit, and fixes gaps in it.